**Q: IT admin here. My understanding is that Coefficient SuperAgent only reaches systems I've signed off on. Correct? And which systems are we talking about?**

Correct. Coefficient SuperAgent, the data agent listed in the Claude marketplace, connects only to the systems that a company's admin approves. Its listing names seven examples: Salesforce, HubSpot, NetSuite, QuickBooks, Snowflake, Databricks and Tableau. These are introduced with "such as," so they are examples of what an admin might approve. Whichever systems you approve are the ones SuperAgent draws on when it answers questions about pipeline, revenue, customers and other business data.